**Q: My `client.join()` call in the web Zoom Video SDK keeps failing. How do I work out why from the error?**

Read the error text. The Session Join Pattern in the partner-built Zoom plugin for Claude takes `error.reason`, falls back to `error.message` and then to `'Unknown error'`, and checks the text for four keywords in order. It treats "signature" as an invalid signature, so the JWT should be regenerated. "Session" means the session was not found, and the host may not have started it. "password" means an invalid password. "Permission" means permission was denied, so camera or microphone access should be checked.

```javascript
const errorMessage = error.reason || error.message || 'Unknown error';

if (errorMessage.includes('signature')) {
  console.error('Invalid signature - regenerate JWT');
} else if (errorMessage.includes('Session')) {
  console.error('Session not found - host may not have started');
} else if (errorMessage.includes('password')) {
  console.error('Invalid password');
} else if (errorMessage.includes('Permission')) {
  console.error('Permission denied - check camera/mic access');
}
```